The voting period for a Model Context Protocol (MCP) SEP stays open for the full seven days under SEP-3398, accepted 2026-10-14. The one exception is a shortened emergency vote under hard freeze, the stage that begins one month before release. A material change to the proposal during voting returns it for review, so votes cast on the earlier revision cannot accept it. A vote that cannot conclude before the Core Maintainer review window closes is deferred to the next window, and a partial result does not count as acceptance.